A property manager in Lithuania has four loose ends before a meeting. A tenant quoted a court case number at her. She wants to know what has been decided on the general subject. A long legal document needs one passage found, and she wonders what her municipality advises.

The Vasara plugin for Claude, which searches Lithuanian and EU legal sources, supports each of these tasks. With it she can look up a court decision by its case number, which handles the tenant's reference. She can search by topic when she has a subject and no number. For the long document, Vasara can pull out specific passages. For the last question, it can check guidance from state authorities and municipalities. Using it takes a Vasara account, either free or paid.